"User data" is not an acceptable answer when a product team is asked what personal data its feature touches; the specific fields are wanted. That question sits among others on the nature of the feature or change, the user problem it solves, whether data is newly collected or already held, and the kind of processing involved (storage, analysis, sharing, automated decisions). Claude is to gather these answers conversationally, before writing anything. They form the "What and why" intake of pia-generation, the Privacy Impact Assessment skill in Anthropic's claude-for-legal privacy-legal plugin.